**Requiring assignment to narrow the Claude for M365 Bedrock role**

Requiring assignment is the Microsoft Entra ID setting that narrows access to the Amazon Bedrock role used by the Claude Office add-ins. Applied to the enterprise application whose ID the role's trust policy names, it makes Entra ID issue tokens for that application only to assigned users. The control sits in Entra ID because AWS has no condition key for group membership with an OIDC identity provider. Assignment limits who can get a token, not which roles that user can assume. With several team roles, every assigned user passes the trust policy of each role naming the application.